**I'm pulling my organization's spend limit increase requests from the Claude API for a dashboard. I assumed the newest ones come back at the top. Is that right?**

Yes. The List Spend Limit Increase Requests endpoint, part of the Claude API's beta organization endpoints, returns spend limit increase requests most recent first. The call is:

```
GET /v1/organizations/spend_limit_increase_requests
```

For a dashboard that shows the latest activity at the top, the order the endpoint returns already matches. When you want one particular request from that list, the same path with the request's ID appended, `/v1/organizations/spend_limit_increase_requests/{spend_limit_increase_request_id}`, retrieves it with a `GET`.